Human review comes before any fix merges in the on-call setups that startups described to Anthropic, and engineers begin an investigation on their own only when a problem is genuinely new. Claude handles the rest of the first pass: it picks up items on arrival, looks into the codebase and whichever tools it has access to, and then either opens a draft pull request for a contained fix or passes the issue, with its investigation, to the right person. The Claude Tag guide for startups, dated November 13, 2026, describes this workflow.